A newcomer does not need to memorize the installation steps, and cloning alone sets nothing in motion: no probe, connection or run happens until the user explicitly agrees. When Claude opens its first session in a clone where `STACK.md` has not yet been generated, it explains who it is, describes the five phases of setup and offers to begin. This deliberate absence of install-time triggers is how Anthropic's On-Call Kit, published as anthropics/oncall-kit, greets a new team.